On Claude Platform, sign-up from your connector adds a dialog box in Claude that offers **Continue with Claude** to people who add your connector. The dialog box starts out off for your listing. You ask Anthropic to turn it on, and Anthropic reviews the connector before doing so. The feature belongs to Signing in with Claude, a Beta Service. That means prerelease software: its endpoints, parameters and behavior can change during the beta, and it might not be suitable for production use.